A session already in progress in a Slack channel doesn't move when an Owner points that channel's name pattern at a self-hosted environment, because it keeps the environment it started on. Only sessions begun later in matching channels use the new choice. If someone renames a channel, for instance to a name beginning with `inc-`, its subsequent sessions are governed by rules matching the new name, such as `inc-*`. This timing is how a channel rule's environment behaves in Claude Tag.